**I've been reading the Pushwoosh ManyMoney tool list and figured the connect tools were all for Meta. Did I get that wrong?**

Partly. Pushwoosh ManyMoney, which connects an AI client to a Pushwoosh project and is listed in the Claude marketplace, shows four connection tools, and only two of them concern Meta: `connect_meta_ad_accounts` and `connect_meta_integration`. A third, `connect_stripe_integration`, is for Stripe. The fourth is `connect_legacy_email_template`, whose name refers to a legacy email template. More broadly, the plugin's description says it manages integrations such as Stripe, Meta, Segment and Shopify.